**Q: I added prompt caching to my Python chat app on the Claude API. When I track how full the context window is, I can ignore cached tokens, right?**

No. Cached tokens still count toward the context. The Claude Cookbook's session memory compaction recipe (published January 16, 2026; Python Anthropic SDK, `claude-sonnet-4-6`) includes them in `InstantCompactingChatSession.chat()`. After each reply, the method adds regular input tokens, cache-read tokens and output tokens:

```python
cache_read = getattr(response.usage, "cache_read_input_tokens", 0) or 0
total_input = response.usage.input_tokens + cache_read
self.current_context_window_tokens = total_input + response.usage.output_tokens
```

The first line is defensive: `getattr` supplies 0 when the attribute is absent, and `or 0` covers a value of `None`. The class compares the resulting total against its thresholds to decide when to build the conversation summary and when to compact.